To check whether a particular person has been sent an invite to an organization, filter the Claude API's invite list by the address the invite went to. Capitalization does not matter, because the comparison is case-insensitive and normalized, identical to how the Users list matches its own `email` filter. The parameter for this is also called `email`, and it is an optional query parameter of `GET /v1/organizations/invites`, the List Invites endpoint in the beta organization API.